`tool_uses`, in a Claude API Python SDK script, is a list of the tool calls Claude made, filtered out of `response.content` by block type. A length above one shows that parallel calls (several in one response) were made. Each item offers `name` for dispatch, `input` for the arguments, and `id` for the result's `tool_use_id`.

```python
tool_uses = [block for block in response.content if block.type == "tool_use"]
if len(tool_uses) > 1:
    for tool_use in tool_uses:
        print(tool_use.name, tool_use.input, tool_use.id)
```